**Steps Claude follows when the playground skill from claude-plugins-official runs?**

There are four. First, Claude identifies the playground type from the user's request; a playground is a single HTML file with controls, a live preview and a copyable prompt. Second, it loads the matching template from the skill's `templates/` folder. Third, it follows that template to build the playground, and if the topic doesn't fit any template cleanly, it takes the closest one and adapts it. Fourth, after writing the HTML file, it launches the file in the user's default browser by running:

```
open <filename>.html
```

These steps come from the `playground` skill in Anthropic's claude-plugins-official GitHub repository.